An instructor is preparing a workshop on building MCP servers and wants students to use a released inspection tool. She does not want them building something from a development branch, so she needs to know when the redesigned version is meant to ship.

The Inspector V2 Working Group of the Model Context Protocol community answers this in its charter. Its target is the end of Q2 for publishing the new Inspector family and making it generally available. The family has three members: the browser-based Web Inspector, the command-line CLI Inspector and the terminal-based TUI Inspector, all sharing the common code layer called Inspector Core. The existing Inspector is due to be deprecated by that same deadline. Because the date is a success criterion and still a goal, she checks the group's quarterly updates in its GitHub Discussions category before fixing the syllabus.